**A localhost fetch rejected with only a generic error**

On Claude Code versions earlier than v2.1.268, asking WebFetch for a localhost address or a bare intranet name produced an error that didn't mention the real cause, the missing dot in the hostname. Later versions spell out that WebFetch cannot fetch localhost or other dotless hostnames and direct Claude to `curl` through Bash. The older, generic text for these URLs was `Invalid URL`.